**What's `auto_raise` for? It's null on nearly every row we pull.**

It describes an automatic raise of the spend limit identified by the row's `spend_limit_id`. In the Claude API's List Effective Spend Limits endpoint (`GET /v1/organizations/spend_limits/effective`, beta, Claude Enterprise organizations only), two conditions must both hold for the field to be populated. The row's `source`, the scope the limit comes from, has to be the member's own per-user limit (type `user`), and that limit has to have an automatic raise. A limit inherited from a seat tier, group or the organization always shows `null`.

When `auto_raise` is present, its `spend_limit_increase_request_id` is a tagged ID starting with `slir_`. It points to the spend-limit increase request whose automatic approval set the limit.